**Q: My team inherited a big codebase, and I'd like Claude Code to look around and understand it first, before it changes anything. Do I need to spin up a container for that?**

No container is necessary. Use plan mode, the permission mode that Claude Code provides for exploring a codebase before changing it:

```bash
claude --permission-mode plan
```

This setup has no isolation requirement, so you can run it directly on your machine. In plan mode, reads run without asking you, along with commands that the classifier model from auto mode reviews and approves. When you're ready to move from exploring to changing code, you can switch the running session's permission mode at any time, with Shift+Tab in the CLI.